**Unassigning one number or all numbers from an auto receptionist**

To take a single number away from a Zoom Phone auto receptionist, call `DELETE /phone/auto_receptionists/{autoReceptionistId}/phone_numbers/{phoneNumberId}`, which is `unassignAPhoneNumAutoReceptionist`. Leaving off the final ID changes the effect: `DELETE /phone/auto_receptionists/{autoReceptionistId}/phone_numbers` unassigns every number and is named `unassignAllPhoneNumsAutoReceptionist`. Numbers are assigned by sending POST to that shorter path, the Zoom Phone API operation `assignPhoneNumbersAutoReceptionist`.